Controlling the shape of a reply on Claude Haiku 5.5, Sonnet 4.6+, Opus 4.6+, Mythos 5/5.1/5.2 or Fable 5/5.1/5.2 is a job for structured outputs, configured in the Anthropic C# SDK with `OutputConfig.Format`. That setting replaces a technique these models reject: writing the start of the assistant's turn as the final input message. In C# that final message is a trailing `AssistantMessageParam`, the technique is called prefilling, and on the listed models the request fails with status 400.